**Handling many-step procedures in an Agent Skill**

Consider an Agent Skill on Claude Platform whose creation and editing procedures have each become long and complicated. Keeping every step in `SKILL.md`, the Skill's main instruction file, is not the only choice. The author can give each procedure a file of its own and leave an instruction telling Claude which one to read for the task at hand, so a creation request leads to one file and an editing request to another. Placing workflows in separate files like this is a suggestion worth considering for large, many-step workflows.